**Q: Is there a standard way to sort Claude API latency fixes, or do I just try them at random?**

Sort them by what each one puts at risk, which gives three groups. Request and display settings cover prompt caching, streaming and thinking display. Loop and output changes cover input tokens, the agent loop and output tokens. Tradeoffs cover fast mode, effort, model choice, turning thinking off and limits on the longest task.

If you have no reason to prefer another sequence, such as a specific requirement or a profile of your workload, test them in exactly that order: settings first, loop and output changes second, tradeoffs last. Every group goes through your eval, the set of test cases that checks answer quality, including the first group.